**`HOST` and `ALLOWED_HOSTS` in the Managed Agents MCP server**

`HOST` and `ALLOWED_HOSTS` are the two settings used to serve the HTTP server of the Managed Agents MCP server, in anthropics/claude-quickstarts, from a non-default address. By default that server binds `127.0.0.1`, while the old `cma-mcp` version from claude-cookbooks listened on every interface. A user who wants another address sets `HOST` and lists the public hostname in `ALLOWED_HOSTS`:

```
HOST=<address>
ALLOWED_HOSTS=<public hostname>
```

Requests that arrive with any other `Host` header are refused.